`input_memory_store_too_large`, `input_memory_store_unavailable` and `input_session_unavailable` are the input-related `error.type` values for a dream, part of a non-exhaustive error list. A dream is the research-preview Claude Managed Agents job that reads a memory store and past sessions to produce a new store. The first value means the input store exceeds the pipeline's size limit. The second means the input store was archived or deleted after the dream was created. The third means an input session was deleted after the dream was created.